**One scale factor for both axes**

When the copy of an image shown to Claude keeps the original's aspect ratio, separate horizontal and vertical factors are unnecessary. Dividing the original's width by the viewed width is enough. If the original is twice as wide as the view, `x1=100` becomes 200, and the y values double too.

```python
scale = original.width / view_w
```

The scaled values are rounded into a box for Pillow's `original.crop(box)`. LANCZOS resampling then brings the crop to `zoom_size(cropped.width, cropped.height)`, the biggest size Claude's image limits allow. The Claude Cookbook's Python zoom tool performs this sequence in `handle_zoom()`.